`new_tab` arrives with an empty `input` in the Claude API's browser use tool (`browser_toolset_20260801`). Your application opens the tab, makes it active, and returns the full inventory plus exactly one `tab_opened` state change matching the active entry. Report the URL the tab was opened at, not a later redirect target; later results report the tab's then-current URL.

```json
{
  "type": "tool_result",
  "tool_use_id": "toolu_01WvHSbQVV9j5nWGvTmk4vNL",
  "toolset_name": "browser",
  "content": [
    {
      "type": "browser_state",
      "tabs": [
        { "tab_id": "tab-1", "title": "Documentation", "url": "https://example.com/docs" },
        { "tab_id": "tab-2", "title": "Pricing", "url": "https://example.com/pricing" },
        { "tab_id": "tab-3", "title": "", "url": "about:blank", "active": true }
      ],
      "state_changes": [{ "type": "tab_opened", "tab_id": "tab-3" }]
    }
  ]
}
```